# Planning an MCP server with TypeScript SDK v2: questions and answers

**Should a feature be a tool, a resource or a prompt?**
In the Model Context Protocol (MCP), ask who triggers it. If the model should call it, make it a tool, and that includes operations with side effects. If it is read-only data that the client application fetches by URI and attaches as context, make it a resource. If it is a message template that a user invokes by name, make it a prompt.

**What does a prompt look like?**
`registerPrompt` takes a name, options with an `argsSchema`, and a handler that returns `messages`. The `completable()` wrapper below lets clients autocomplete the team name as the user types.

```typescript
const TEAMS = ["engineering", "marketing", "sales"];

server.registerPrompt(
  "example_team_report",
  {
    title: "Team report",
    description: "Summarize who is on a team",
    argsSchema: z.object({
      team: completable(z.string().describe("Team name"), value => TEAMS.filter(team => team.startsWith(value)))
    })
  },
  async ({ team }) => ({
    messages: [
      {
        role: "user",
        content: { type: "text", text: `Use example_search_users to find everyone on the ${team} team, then summarize the team in a short table.` }
      }
    ]
  })
);
```

**Which transport fits?**
The mcp-builder skill's SDK v2 guide in the anthropics/skills repository recommends stdio for local tools that a host starts as a subprocess, and Streamable HTTP for remote services and multiple clients.

**Is Express required for Streamable HTTP?**
No. Adapters exist for Hono (`@modelcontextprotocol/hono`) and Fastify (`@modelcontextprotocol/fastify`). On the web-standard runtimes Cloudflare Workers, Deno and Bun, the handler returned by `createMcpHandler` is mounted with nothing more than `export default handler`, with Host/Origin checks placed in front as the SDK's web-standard docs describe.